A wholesale florist has five minutes between deliveries to see how much she is committing to suppliers and which items are already on their way.

The default output of the restock skill in Anthropic's Small Business plugin is a visual artifact, an HTML page in the house style. The lead stat tile shows the total committed, in dollars. Each SKU, or individual stock item, is a row showing its velocity (how fast it sells), its stockout date and its reorder size, set in tabular-nums. Anything already inbound carries a pill, a small marker on that row.

The purchase order documents and any import file for the books ride along as working files, not second deliverables. The florist has one page to read, with the supporting files there when she needs them.